An engineering manager at a game studio got Claude Code's usage numbers to print in her terminal and wonders whether that is enough. Her director wants a quarterly chart of spending over time.

According to Kashyap Coimbatore Murali's Claude Code ROI guide, it is not enough. Printing to the terminal uses the console exporter (`OTEL_METRICS_EXPORTER=console`), and the guide treats that output as "just debugging", a way to confirm that telemetry works. For actual ROI (return on investment) measurement, the guide says Prometheus is needed, because it provides dashboards, historical data and executive-ready visualizations. A chart of spending over a quarter depends on that historical data. The guide's next steps are to start its Prometheus setup with Docker Compose and switch the exporter to `OTEL_METRICS_EXPORTER=otlp`, so that Claude Code sends its metrics to Prometheus.